Same ID as before, the finished output as content, and `status` omitted: this is how Anthropic's Python example for async tools reports to Claude that slow work ended well. The `tool_use_id` matches the running result that the loop sent through the Messages API when the work began, and the content comes from the completed future.

```python
{"type": "tool_result", "tool_use_id": tool_use_id, "content": future.result()}
```

This block is the final result of a successful background call.